**Q: My MCP server would talk to a desktop app on the user's computer, and a friend's wraps a REST API. Would Anthropic's `build-mcp-server` skill point us the same way?**

It would point you in different directions, because the skill maps what a Model Context Protocol (MCP) server connects to onto a likely deployment. Your case, a local process, filesystem or desktop app, points to MCPB (a local server packaged with its runtime) or local stdio. Your friend's case, a cloud API such as SaaS, REST or GraphQL, points to a remote HTTP server.

The skill lists two more cases. Hardware, OS-level APIs or user-specific state lead to MCPB. Pure logic or computation with nothing external can go either way, and the default is remote.